Three placements, three outcomes: that was how the Claude API treated cache control for tool results and documents from May 1, 2025. Setting it on a block other than the last within `document.source.content` or `tool_result.content` caused a validation error. Setting it on the last such block still worked, because a backward compatibility rule shifted it to the parent automatically. The placement that the API required was directly in the parent `content` block of `tool_result` and `document.source`.